Once an application has run a tool and holds an output such as "14 units in stock", it has to hand that text to Claude. The Claude Messages API expects it in a `user` message whose content is an array. The block inside carries the output in `content` and copies the `id` of Claude's `tool_use` block (the tool call) into `tool_use_id`. Its type is `tool_result`.

```json
{"role": "user", "content": [
  {"type": "tool_result", "tool_use_id": "toolu_abc123", "content": "14 units in stock"}
]}
```